Tomás, a site reliability engineer at a newspaper, got browser sign-in working through a proxy that turns down numeric destinations. Yet inference through Anthropic and metrics export are still being refused by that proxy.

His Claude apps gateway (v2.1.331 or later) runs with `CLAUDE_GATEWAY_IDP_CONNECT_BY_HOSTNAME=1`, which makes it give the proxy his identity provider's hostnames. That setting doesn't extend to three kinds of traffic, which the gateway still connects to by IP address:

- `provider: anthropic` upstreams, the entries that send inference to Anthropic
- the Workload Identity Federation token exchange for those upstreams
- `telemetry.forward_to`, the telemetry export destination

The fix is on the proxy side. Tomás adds rules allowing `CONNECT` to the IP addresses of those hosts, alongside the rules that allow his identity provider's hostnames.